Suppose most of a Claude Enterprise organization should start conversations on Claude Opus, while research and analysis staff should start on Claude Fable. The admin sets Opus as the org default under Organization settings > Models, then opens Organization settings > Roles, selects each research or analysis role, and chooses Fable on its Models tab. These role-level defaults are a feature of Custom Roles.